**What does `failed to convert object version` mean in the Managed Agents dispatcher log, and is the fix dangerous?**

It shows up when a GKE cluster running self-hosted Claude Managed Agents upgraded (to 1.37.2-gke.1325000) before the Agent Sandbox move to `v1beta1` was finished. A resource type still records `v1alpha1`, and until that changes, no sandbox starts or resumes.

The fix is step 5 of the move, recording `v1beta1` as the only stored version. It's dangerous: it could make every object of a type unreadable. Ask Google Cloud support first, unless step 4 (storing every object as `v1beta1`) patched every object on 1.36.3-gke.1767000 or a later 1.36 version.

```bash
kubectl patch crd sandboxes.agents.x-k8s.io --subresource=status \
  --type=merge -p '{"status":{"storedVersions":["v1beta1"]}}'
```

The same patch applies to `sandboxclaims`, `sandboxtemplates`, and `sandboxwarmpools`, each ending in `.extensions.agents.x-k8s.io`.